All 12 plugins in Anthropic's claude-for-legal repository share one set of company details, so an edit to the company name, industry, jurisdictions, practice setting or stage reaches beyond the privacy plugin. When a user makes such an edit through `/privacy-legal:customize`, the skill has Claude point out that every one of the 12 is affected. The place where Claude is told to write the new value is the shared profile, `~/.claude/plugins/config/claude-for-legal/company-profile.md`.